The Custom tier is for organizations that need Claude API limits higher than the Scale usage tier provides. To ask for it, contact sales through the Rate limits page in the Claude Console (platform.claude.com/spending/rate-limits). On Claude Models on Google Cloud (Anthropic managed) and on Claude Platform on AWS, use **Request higher limits** on that page if the option is shown.